**Deny and ask rules written through a symlinked directory in Claude Code**

A Claude Code deny or ask rule whose `//`, `~/`, or `/` pattern passes through a symlinked directory also applies at that directory's real location, on macOS and Linux. On macOS, for instance, `/etc` resolves to `/private/etc`:

```text
Read(//etc/**)
```

As a deny rule, this blocks `/private/etc/hosts` as well. The behavior depends on version. Before Claude Code v2.1.268, a rule of this kind didn't apply to a path given by its real location.